In an interior design app, a lead agent hands lighting, fabric and budget questions to separate helpers. The developer wants a panel per helper showing its activity, with buttons to stop it or close it out, and has been asking each helper to write its own log. Claude Managed Agents (beta, header `managed-agents-2026-04-01`) already separates this activity. In a multiagent session, each agent works in a session thread, and every thread has its own event stream.

Developers can list a session's threads to build the panels and read each thread's events to fill them. Interrupting a thread covers the stop button, and archiving covers closing it out. Tool permissions can also be handled across threads. A subagent's thread stays available until it is archived, so the lead agent can keep sending it follow-up messages until then.